How large is a model's context window when Claude is called through an AWS account, and when will that model be retired? For Claude Platform on AWS, both answers can be read from what applies on the first-party Claude API: the per-model context limits match, and one lifecycle schedule governs deprecation and retirement on both. Launch timing lines up too, with new models typically reaching Claude Platform on AWS on the day the Claude API gets them.